**How long do uploaded files stick around?**

*I upload a few reference PDFs through Claude's Files API and use their IDs in Messages requests. Do they vanish when the conversation ends, or should I be cleaning up?*

Ending a conversation doesn't remove them. A file in the Files API is retained until one of two things happens: someone explicitly deletes it, or it reaches its configured expiration. Files are not scoped to a conversation, session or end user, and any API key with access to the workspace can access them. Cleanup is worth planning, because an organization has a 1 TB storage limit, and reaching it produces a 400 "storage limit exceeded" error. Listing and deleting files are both free operations.